**Process groups of the `post-session` hook and session child**

The `post-session` hook and the Claude session child on a Claude Code self-hosted runner each run in their own POSIX process group, apart from the runner's. Signals sent to the runner's whole process group therefore miss both of them. Examples include shell job control, a group-wide watchdog, or this command in a wrapper script:

```bash
kill -- -<pid>
```

Those signals do reach the runner itself and any subprocess of a `checkout` hook in progress, which stays attached to the group on purpose. Self-hosted environments are in public beta on Team and Enterprise plans.